Six skills divide up the fund administration tasks in one Claude marketplace plugin. Reconciling the general ledger to the subledger is handled by gl-recon, and finding the root cause of a reconciliation break by break-trace. Period-end accruals belong to accrual-schedule, balance-sheet account schedules to roll-forward, flux commentary to variance-commentary, and checking limited partner statements against the fund's net asset value pack to nav-tieout. Together they make up the Fund Admin plugin.